# Support thread: reasoning no longer carries over since we added a gateway

**Operator:** We moved our self-hosted Claude Managed Agents server from `inference.provider: anthropic` to `gateway` with `format: anthropic-messages`. Nothing errors, but agents seem to lose their earlier reasoning between calls.

**Support:** Check `inference.thinking_binding` (`CMA_INFERENCE__THINKING_BINDING`). To let a model keep its reasoning, the server can send the model's earlier thinking back with every call. That setting determines whether the call includes the `thinking.block_binding` field and the `thinking-binding-controls-2026-08-01` beta. Without them, models that omit thinking text by default lose their earlier reasoning, and no error is raised.

**Operator:** We never set it.

**Support:** Then the move changed it for you. Its default is `true`, except with `gateway`, where it is `false`. Does your gateway forward both the field and the beta?

**Operator:** The gateway team says it does.

**Support:** In that case, turn it on and restart the servers:

```yaml
inference:
  provider: gateway
  thinking_binding: true
```

Your format qualifies. The setting is available with `anthropic`, with `bedrock`, and with `gateway` only when the format is `anthropic-messages`.

**Operator:** And if the gateway team is wrong?

**Support:** If the gateway or the provider behind it refuses the field or the beta, turns can fail, and the remedy is to set `thinking_binding` back to `false`. A refusal doesn't always show up that way, though. For some refusals the server resends the call without the field and the beta, and the turn goes through. A successful turn therefore doesn't prove that the gateway accepted them.